Curating what an agent remembers involves two jobs: tidying the entries already saved, and noticing lessons in earlier conversations that were never written down. Claude Managed Agents covers both in one asynchronous job that looks at past session transcripts and the agent's memory store together. What comes back is a reorganized store with newly surfaced insights added. This capability is called Dreams, and the Claude API provides it as a research preview.